**`isDeferred` on `$.tool.register`**

`isDeferred` was added to `$.tool.register` in Claude Code 2.1.293 (October 7, 2026). `$.tool.register` is available to mods, the extensions that hook Claude Code events and call its `$` functions. The option controls where a registered tool's schema appears. With the value below, the schema is listed in the prompt from the start instead of sitting behind tool search:

```
isDeferred: false
```